One retailer's engineers might favor the control of the Messages API, another's might prefer the Claude Agent SDK, and a third group might want Anthropic to host the runtime through Claude Managed Agents. All three can build a shopping or merchant agent with Claude from the same starting point, because one open-source blueprint runs on each of those build paths. It is the blueprint in Anthropic's commerce agent use-case guide.